**New to Claude Code. I picked a newer model and got a 400 about "thinking.type.enabled". Am I supposed to edit some config?**

Config edits aren't the fix; your Claude Code install is older than the minimum version for the model you selected. The CLI sent a thinking configuration that the model no longer accepts, and the API answered:

```text
API Error: 400 ... "thinking.type.enabled" is not supported for this model. Use "thinking.type.adaptive" and "output_config.effort" to control thinking behavior.
```

Update from your shell and then restart Claude Code:

```bash
claude update
```

On the stable release channel, the newest stable build can still be too old, in which case you move to the latest channel before updating. If upgrading isn't possible, run `/model` and select Opus 4.6 or Sonnet 4.6 instead.